**Redirecting Bedrock traffic from `ant` to a different URL**

To point the Claude Platform CLI, `ant`, at a URL other than Amazon Bedrock's defaults while in Bedrock mode, `--base-url` won't help, since it is not used there. A dedicated override stands in for the `bedrock` URL and the `bedrock-runtime` URL together. Because `ant` takes that value verbatim and adds no path, write `/anthropic` into it yourself when `beta:bedrock:*` commands require that path. The override is `ANTHROPIC_BEDROCK_BASE_URL`, or `--bedrock-base-url` as a flag.